# Prompt review: asking Claude Cowork for quarterly performance reviews

An engineering manager submitted this first attempt for Claude Cowork:

```text
Write quarterly reviews for my team.
```

**Comment 1: demand evidence.** Nothing here ties statements to real work. When every claim has to carry linked evidence, the draft can be defended in calibration.

**Comment 2: bring in the previous review.** Without prior context, the result is a snapshot of a single quarter. Pointing at the growth areas from each engineer's last review lets the new one track progress.

**Comment 3: name the framework.** Put your organization's review framework in the working folder and refer to it. Each draft then maps to your levels and competencies in place of a generic ladder.

**Comment 4: set the boundary.** Say that the rating is yours. That instruction tells Claude where its job ends: the draft collects and organizes the evidence and stops there, and the judgment calls remain with you.

The revised prompt addresses all four comments:

```text
I'm writing quarterly reviews for my reports. For each engineer in my team list, draft the review in our framework with evidence linked for every claim, drawing on their work this quarter and their last review's growth areas. Flag where I need to add my own judgment; do not write the rating.
```

**Two optional improvements.** Appending "flag anything you're not confident about" shows you where to look first when you read the draft. Dropping an example that you like into the working folder leads Cowork to match its structure and voice.